**Q: We're at the venue doing Agent Battle, everything installed, but setup ends with `bot did not register with the relay`. How do I narrow this down, and when is it out of my hands?**

The `/cwc-setup` playbook in anthropics/cwc-workshops gives two checks. Start by reading `/tmp/mc-bot.log` and looking for the `[relay]` lines. Then confirm that your machine can reach the event server, which your bot connects to outbound:

```bash
curl $EVENT_URL/api/config
```

`EVENT_URL` is defined in the workshop's `.env.event` file. If the event server is fine but WebSockets can't connect, the venue network may be blocking them. At that point the playbook says to escalate to the facilitator.